**I was about to delete `httpx` from `pyproject.toml` now that we're on anthropic 1.x, and leave `httpx2` out since pip installs it for me anyway. Any objections?**

Check your imports before doing either. The `anthropic` Python SDK 1.x replaced `httpx` with its maintained fork `httpx2`, and it's true that `httpx2` arrives transitively, as a dependency of `anthropic`. A package that your own modules import directly should still be declared, though, so add `httpx2` if any file has `import httpx2` or `import httpx2 as httpx`. Write it as `httpx2>=2.0`, since its versions start at 2.0.

For `httpx`, the test is whether the project uses it for something other than the SDK. Keep the entry if, say, a webhook sender still relies on it. Remove it if the SDK was the only reason it was there.